Quiz night at a pub runs on a small program that asks the Claude API for trivia rounds. The host has learned to press "generate" a second time when it fails, but lately the second and third presses fail in the same way, with HTTP 400.

A 400 `invalid_request_error` is not retryable, so pressing again only resends the fault. The developer checks the outgoing body for three of its causes:

- **Malformed JSON**, for example a body that is missing its closing brace.
- **A parameter of the wrong type**, such as a string where an integer is expected: `"max_tokens": "800"` instead of `"max_tokens": 800`.
- **An empty `messages` array**, sent as `"messages": []`.

Any one of these is enough to trigger the error. In this program, clearing the topic box left `messages` empty, so the button now stays disabled until there is a message to send.